Licenses have been bought and logins emailed, yet a university's learning and development lead suspects that this will not be enough to get staff using a new AI tool. She wants an example of what else a large employer provided.

Bain & Company's rollout of Claude to its 19,000 employees paired access with enablement and governance. Employees received onboarding materials, trainings and webinars, together with expert support. The firm also tracked user experience and feedback through ongoing surveys. When Bain advises clients on their own deployments, it points to that structure rather than to access alone. These details were described on August 25, 2026, when Bain and Anthropic announced their global partnership.